`time_bucket_width="1d"` in a Python SDK cost request makes the Usage and Cost Analytics API return separate rows for each day of a report by project or project tag (beta, Claude Enterprise):

```python
import anthropic

client = anthropic.Anthropic()
rows = client.beta.organization.analytics.cost.list(
    starting_at="2026-11-01T00:00:00Z",
    ending_at="2026-12-01T00:00:00Z",
    group_by=["claude_project_id", "tags.claude_project[cost_code]"],
    time_bucket_width="1d",
    limit=1000,
)
```

The range can be up to 31 days. Separate limits on grouping by project or project tag apply to shorter time buckets and other dimensions.